A developer adds a cancel button to a chat app built on an agent. She expects her tool-failure counter to rise when users press it, but the counter stays the same.

This is expected in the Python Agent SDK (`claude-agent-sdk`). Cancelling a running tool with `interrupt()` does not fire the `PostToolUseFailure` hook, the callback that runs when a tool execution fails. The tool result carries the interruption message instead, so she should look for cancellations there.

The hook's input, `PostToolUseFailureHookInput`, does have an optional `is_interrupt` field (`bool`), but its meaning is narrower than the name suggests. It is True when the failure reached Claude Code as an abort rather than as an error the tool reported. She can use it to split the failures that do arrive:

```python
def failure_kind(hook_input):
    return "abort" if hook_input.get("is_interrupt") else "other"
```